**Keeping a person in the loop before a shell command executes**

An analyst chatting with an agent about a spreadsheet may want the chance to refuse a shell command before it executes. A sample app for Claude Managed Agents (beta) builds that step into the conversation: whenever the agent reaches a bash command, an inline control lets the user permit or reject it first. That control is the Allow/Deny gate, and the sample is the assistant-ui quickstart.